**Q: We reach Claude through Microsoft Foundry and Google Cloud. I assume resuming paused turns is limited to Anthropic's own API while it's in beta?**

No, both of your platforms have it. Resumable Messages, which continues a paused turn through a resuming request, is available in beta on each of these:

- Claude API
- Amazon Bedrock
- Amazon Bedrock (bedrock-runtime)
- Claude Platform on AWS
- Claude Models on Google Cloud (Anthropic managed)
- Claude Models on Google Cloud (Google managed)
- Microsoft Foundry

On Google Cloud, that covers the Anthropic managed and the Google managed offerings alike. The two Bedrock entries carry restrictions: neither offers the feature in AWS GovCloud, and bedrock-runtime supports it only through InvokeModel, not Converse.